**Q: Why won't the Anthropic Python SDK let me pass both IDs positionally when I fetch one memory from a memory store?**

Because `memory_store_id` is keyword-only there. On the beta resource `client.beta.memory_stores.memories`, the methods `retrieve`, `update` and `delete` share the signature `(memory_id, *, memory_store_id, **params)`. The memory's ID goes first, and the store's ID must be given by name. All three use the path /v1/memory_stores/{memory_store_id}/memories/{memory_id}: `retrieve` sends GET, `update` sends POST and `delete` sends DELETE. You get a `BetaManagedAgentsMemory` from `retrieve` and `update`, and a `BetaManagedAgentsDeletedMemory` from `delete`.

```python
# client is your Anthropic Python SDK client
memories = client.beta.memory_stores.memories

memory = memories.retrieve(memory_id, memory_store_id=memory_store_id, **params)
memory = memories.update(memory_id, memory_store_id=memory_store_id, **params)
deleted = memories.delete(memory_id, memory_store_id=memory_store_id, **params)
```